**Q: Am I right that `transcript-reader` in the Earnings Reviewer template queries FactSet while it reads the call, so it can check the numbers?**

It can't, because `transcript-reader` has no connectors at all. In the Earnings Reviewer managed-agent template from Anthropic's `anthropics/financial-services` repository, `transcript-reader` is the only tier that touches untrusted documents, meaning the earnings transcripts and press releases. Its tools are limited to `Read` and `Grep`. What it returns is JSON that is capped in length and validated against a schema. FactSet and Daloopa access belongs to another tier, `model-updater`/Orchestrator, which has those connectors in read-only form and does not touch the untrusted documents itself.